Three to four acquisition targets a day get screening reports at Anthropic, assembled from notes and public data and rolled up into memos in minutes, Alice Fong wrote in May 2026. With first drafts handled this way, the people involved can concentrate on judgment and on making the call. The team is Anthropic's corporate development and investor relations group, and the tool it uses is Claude Cowork.